Aisha manages a yoga studio. Less money left the bank on payday than her instructors earned, and she can't see where the rest should be recorded.

According to the Books Sync reference of the payroll-prep skill in Anthropic's small-business plugin, a standard payroll journal entry has three credits:

| Account | Side | Comes from |
|---|---|---|
| Payroll liabilities — taxes withheld | Credit | Employee withholding |
| Payroll liabilities — employer taxes | Credit | Employer share |
| Cash | Credit | Net pay actually disbursed |

Cash carries the net pay that actually went out to the instructors. The amount withheld from their pay is credited to the liability for taxes withheld, and the studio's own share of payroll tax is credited to the liability for employer taxes. These three credits stand against two debits, wages expense and employer payroll tax expense, and the entry must balance.